A scheduler holds two numbers for one breakdown: the job that was running when the machine stopped, and the repair ticket maintenance opened. Both get called work orders on the floor, and he needs to put each in the right place.

The downtime record contract of the claude-for-manufacturing plugin (anthropics/claude-plugins-official), emitted by `breakdown-diagnosis` for `daily-production-report`, gives them separate optional fields. `production_wo` is the production work order that was interrupted, when known. It is normalized and paired with `production_wo_verbatim`, the value as originally written, which is null whenever `production_wo` is null. `maintenance_wo` is the maintenance ticket, if one exists, and it is never named `work_order`. The production pair sits among the stoppage fields, while `maintenance_wo` is a diagnosis field. The contract's worked example fills in all three:

```yaml
production_wo: WO-88240
production_wo_verbatim: "88240"
maintenance_wo: LMB-14103
```